**I keep seeing "adaptive thinking" mentioned around Claude Sonnet 5.6. What is it, and is it one mode among several I can pick from?**

Adaptive thinking means that the model itself determines when to think and how much. On Claude Sonnet 5.6 there's nothing else to pick, because it's the only thinking mode the model accepts.

A valid Messages API request takes one of two forms. Either leave the `thinking` field out entirely (it's called `Thinking` in the C# and Go SDKs), or send it with the adaptive type:

```python
thinking={"type": "adaptive"}
```

Two things are ruled out on Claude Sonnet 5.6: switching thinking off and setting a thinking budget. Both return a 400 error. To influence the amount of thinking, use effort, which you set in `output_config`.